**Betas are usually bare-bones, so I figure the Rust client for Claude is a thin wrapper: no streaming, API key only. Fair?**

No. When Anthropic's Rust SDK for the Claude API launched in public beta on December 16, 2026, it came with typed requests and responses, streaming, structured outputs, retries, pagination, and OpenTelemetry tracing. Authentication wasn't limited to keys either. The SDK accepted three methods: an API key, Workload Identity Federation, or an `ant` CLI profile. The beta label does carry one real warning, which is that minor releases can include breaking changes until version 1.0. To try it, run `cargo add anthropic`.